`state` is a parameter in TestDino's session tools, which manage exploratory testing sessions. It accepts a value in display form or in canonical form. The testdino-sessions skill from the TestDino plugin (anthropics/claude-plugins-community) adds a caution to that flexibility: "canonical lowercase values are safest." The display form is therefore allowed, but the skill treats lowercase canonical values as the safer choice.